**Q: When I ask about something stored in Dazzer, what shape of answer should come back, and what is it based on?**

The Dazzer plugin's checking-before-answering skill addresses this. Dazzer, listed in the Claude plugin marketplace, is a memory that you and your team's AI tools read from and save to, and this skill describes how Dazzer answers from what is recorded. The shape depends on what you ask. A question gets one live answer, a topic gets the whole picture, and a name gets the record for that name. As for the basis, the skill covers anchoring each claim in a returned record, so a statement in the answer is tied to something that the memory returned.